`claude_file_uploaded`, `claude_project_file_uploaded`, and `claude_project_document_uploaded` are the three Activity Feed activities in Anthropic's Compliance API that can return Microsoft Purview sensitivity labels, the classifications a file had when it was uploaded. The labels are in beta for Claude Enterprise organizations. These activities omit one piece of a label entry: `label_name`, the label name stored in the file. That field can be returned by file metadata and by chat messages, but the Activity Feed doesn't return it.